A developer at a brokerage is adapting an HTML earnings report to the firm's house style and is reorganizing its scripts. She needs to know which lines must stay in order so that the vertical markers on the price chart keep working. In the report template of S&P Global's earnings-preview-beta skill, those markers come from the Chart.js annotation plugin, which is loaded from a CDN and must be explicitly registered. The template marks this as critical: registration has to happen before any charts are created.

She does not need to add the call herself, because the template's script block already contains it. Her job is to keep it ahead of the chart code:

```js
if (window['chartjs-plugin-annotation']) {
  Chart.register(window['chartjs-plugin-annotation']);
}
```